**Planning a maintenance session for a hand-provisioned MCP tunnel**

A Helm release for MCP tunnels on Claude Platform (research preview) that was installed without programmatic access leaves both credentials to you. With Workload Identity Federation, the chart would rotate the tunnel token atomically through `helm upgrade` and renew the server certificate from a CronJob. Here you use the Console, `openssl` and `kubectl`.

**Certificate.** Work in the `mcp-tunnel/` directory kept from the install and sign with the existing `data/ca.crt` and `data/ca.key`. Do not regenerate the CA; the automated job in the other mode also keeps its CA.

```bash
export TUNNEL_DOMAIN=YOUR_TUNNEL_DOMAIN_HERE
openssl req -new -key data/tls.key -out /tmp/server.csr \
  -subj "/CN=${TUNNEL_DOMAIN}"
openssl x509 -req -in /tmp/server.csr \
  -CA data/ca.crt -CAkey data/ca.key -CAcreateserial \
  -out data/tls.crt -days 90 -extfile data/tls.ext

kubectl -n mcp-tunnel create secret generic mcp-tunnel-cert \
  --from-file=tls.crt=data/tls.crt --from-file=tls.key=data/tls.key \
  --dry-run=client -o yaml | kubectl apply -f -
```

The proxy hot-reloads the certificate from the Secret mount.

**Token.** Prepare the commands first, because clicking **Rotate token** on the tunnel detail page in the Console invalidates the current token immediately. After the click, paste the new token and run:

```bash
kubectl -n mcp-tunnel create secret generic mcp-tunnel-token \
  --from-literal=tunnel-token='eyJ...' --dry-run=client -o yaml | kubectl apply -f -
kubectl -n mcp-tunnel rollout restart deploy/mcp-tunnel
```

Between the click and the end of the rollout, a pod that restarts with the old token cannot reconnect, whether the cause is an eviction, a node drain or an OOM. Keep that gap short. If your availability requirements are stricter, use programmatic access.